**Seven memory tools, one override each**

Seven memory tools can be configured individually on a Managed Agents agent on Amazon Bedrock: "memory_list", "memory_read", "memory_search", "memory_write", "memory_str_replace", "memory_append" and "memory_delete". No tool may appear in more than one override entry. With the Anthropic Terraform provider, each override goes in `tools.memory_toolset_20261030.configs` of the `anthropic_beta_bedrock_agent` resource and must state its tool in the attribute `name`.

```terraform
memory_toolset_20261030 = {
  configs = [{ name = "memory_append", permission_policy = { always_ask = {} } }]
}
```